**Q: I'm new to paid ads and unsure whether our conversions are being recorded properly. Which part of Adspirer Marketing Analytics checks that?**

The skill for this is `adspirer-analytics-conversion-tracking`, included in the Adspirer Marketing Analytics plugin for Claude. It audits conversion tracking and also grades it. The audit spans Google, Meta, LinkedIn and other channels, and it extends to GA4 (Google Analytics 4), Tag Manager and the Meta Pixel. The skill's description lists a user asking whether tracking is set up correctly as a reason to use it, which matches your situation. The plugin is read-only, and its listing says it never changes your accounts.